Thinking blocks from past assistant turns are handled differently by Claude Haiku 4.5 and Claude Haiku 5.5. The older model kept just the latest turn's blocks in context. The newer model keeps the blocks of all earlier assistant turns, and they count as input tokens. Multi-turn conversations grow heavier as a result, beyond what the new tokenizer explains. Thinking block clearing removes the older blocks.